**The eval audit checklist: timing and reporting**

The eval audit checklist, part of the Claude API skill, is run against a freshly built eval of a Claude-powered app before the first paid call. It takes minutes and catches most wiring bugs before they waste a full pass over the inputs. Whatever the audit turns up is best reported briefly, ordered so that the most severe findings come first, along with an offer to fix them.